**Timeline of a kept write root in Anthropic Sandbox Runtime on Windows**

A write root is a directory that a session may write to: an `allowWrite` path, including the working directory. In the alpha Windows support of Anthropic Sandbox Runtime its grant is kept between sessions. The stages below assume a recorded profile read grant with its exclusions, the paths left out of it.

**First session.** The root is tested against the exclusions just as `filesystem.allowRead` paths are, because writing brings read access with it and the grant outlasts the session. This rules out the profile directory, `AppData` and any directory containing an excluded path as a working directory. A project's own directory is the kind of narrower choice to make.

**Each later session start.** The directory is examined again for two wildcard exclusions, `EBWebView` under any directory of `%LOCALAPPDATA%` or of `%LOCALAPPDATA%\Microsoft`. A tool's own directory there can be granted until an `EBWebView` directory appears in it. The examination happens at startup only, not continuously, and a path that exists but cannot be listed is refused like one containing a store.

**The volume goes away.** The disk may be detached, the drive empty, the BitLocker volume locked or the share unresponsive. The grant cannot be taken off, yet `srt-win acl forget` succeeds and marks it pending.

**The volume returns.** The next session start, `forget` or uninstall removes the grant, even if the directory has moved elsewhere on the volume.

**The volume never returns.** The record stays until someone runs the one command that drops it, which also states what is left behind:

```bash
srt-win acl forget --drop-pending <path>
```